Toolset definition overhead for Claude's computer use tool is about 4,500 input tokens when `computer_toolset_20260801` is declared with its default members: about 4,590 on Claude Sonnet 5 and about 4,520 on the other supported models. The tokens cover the member tool definitions and the tool use system prompt. Turning off the `zoom` member through `configs` removes about 410 of them:

```json
{
  "type": "computer_toolset_20260801",
  "configs": {
    "zoom": { "enabled": false }
  }
}
```